The "Choose your provider" step of the Claude Console's Connect workload wizard for Workload Identity Federation offers tiles for GitHub Actions, AWS, Google Cloud, Microsoft Entra ID and Kubernetes. Picking one prefills the issuer URL pattern and the match fields that provider's JWTs support. Any other standards-compliant provider, SPIFFE and Okta included, goes through **Custom OIDC**. Next come the guided fields: issuer configuration, match conditions for incoming JWTs, and names for the service account and federation rule being created.